Does the order matter? A developer at a comic-book distributor has saved the `claude_file_` IDs of order sheets that Claude produced, gathered from Get chat messages while the chats still existed. The worry is that these files must be removed before the conversations are.

With the Compliance API on Claude Enterprise, either order works. Delete file accepts the ID of a file that Claude gave a user before or after the chat is deleted. If the file is already deleted, the call returns 404, which the job should expect for sheets that went away with their chat.

One effect needs care: Delete file removes the file even when another chat or project still uses it, and there is no recovery window. A sheet that a second team depends on should be left out of the run or exported first. The Compliance Access Key needs `delete:compliance_user_data`.